A QA engineer used a dozen skills in one Claude Code session, and somewhere along the way the automatic checks from one of them went missing. He needs to learn which skill it was.

In Claude Code v2.1.304 or later, each source of skills can register at most 1,024 frontmatter hooks and 16,384 matcher characters per session. Debug logging names the skill that crossed the line:

1. Start a new session from the shell with `claude --debug`. In the Desktop app, open a new local session and type `/debug` first.
2. Invoke the same skills in the same order, including those Claude invoked itself. Both totals accumulate skill by skill, so order matters. For a skill that can't be typed as a command, ask Claude to invoke it.
3. Search the debug log for `registers none of its hooks`.

A line containing that text names the skill that went past the limit.